**An agent that talks a lot and takes many turns**

Consider a Claude app whose tasks run over many turns, whose token use is dominated by output, and whose results shift when effort changes. In an eval-driven search across model tiers and effort levels, such a workload most likely finds its cheapest acceptable setup among the stronger tiers running at low effort. The money set aside for repeated eval runs therefore belongs in that upper-left area of the grid. This allocation is what the round-0 diagnostic, run before the grid spends anything, prescribes for the profile.